Upgrading from Claude Haiku 4.5 to Claude Haiku 5.5 calls for three checks, each guarding against a Claude API 400. Does `messages` end with an assistant prefill, a partly written assistant turn? It should end with a user turn, with structured outputs used instead. Are any sampling parameters set to non-default values? Those come out. Does the request contain `budget_tokens`? On Haiku 5.5 the substitute is `thinking: {type: "adaptive"}` together with `output_config.effort`.